A reviewer reading fixes for lost Claude reasoning should be able to tell which have been proven, which are only suggested, and which change behavior without an evaluation to check them. The tags *applied and measured*, *proposed* and *needs an eval* mark those states. For Claude API models with preserved thinking, such as Claude Mythos 5.2, every cause of invalidated `thinking` blocks receives its own diff, numbered by application order, alongside the before-and-after share of broken conversations. Together these diffs make up "Changes" in a preserved-thinking migration report.